**Marking text as a query or a document before embedding it**

Text sent for embedding can be labeled by kind: the value `"query"` identifies it as a query, and `"document"` identifies it as a document. According to the evaluation in the Claude Cookbook retrieval augmented generation (RAG) guide of July 2, 2024, which pairs Claude with Voyage AI embeddings, the argument that carries this label is named `input_type`.

```python
input_type="document"  # or input_type="query"
```